**Q: My Claude Cowork report is full of exact dates, names and quotes. That level of detail means it's probably accurate, doesn't it?**

Detail alone doesn't show accuracy. In a Claude Cowork deliverable, a specific date, name or quote that you can't trace to an input is a warning flag, not a feature.

To verify the facts and figures, start by asking Claude to identify the documents it pulled from. Then open those documents and check them yourself, confirming that what the report says matches the source material. Claude's list tells you where to look, and the confirmation is your step. This check is especially worth doing the first few times you delegate a task to Cowork.